**How small or large can a single Claude citation be?**

*If documents get split into sentences for citations, am I stuck with one-sentence references? Some of my answers depend on a whole paragraph.*

You aren't limited to one sentence. In the Claude API's citations feature, chunking (dividing a document's contents into units) sets the minimum granularity of a citation, meaning the smallest piece that can be cited. Under sentence chunking, Claude can cite a single sentence, or it can chain several consecutive sentences together to cite a paragraph or a longer passage. Your paragraph-level answers fit this scheme. The API applies sentence chunking automatically to plain text and PDF documents that have `citations.enabled=true`.